**Q: I've got custom tools working with the Claude Messages API. If I move to Managed Agents, do I just pass the same `tools` array and keep sending `tool_result` blocks?**

No, the two Claude Platform products wire up tools differently. With the Messages API, each request carries its tool definitions in the `tools` parameter, and after your code runs a tool you return its output to Claude as a `tool_result` block.

In Managed Agents, your own tools are declared on the agent itself, with `type` set to `"custom"`. When Claude calls one of them, the call reaches you as an `agent.custom_tool_use` event. Plan on changing both the place where the definition lives and the code that picks up the calls.